**The two creative lenses**

The Claude Academy course "AI Fluency for creative work" does not assume that AI belongs in a creative practice. Its deliberate starting point is no AI use at all. From that position, a creator applies two analytical tools, the Creative Value Lens and the Production Lens, to decide whether, where, and how AI should enter.

The Creative Value Lens comes first, and it concerns what creative work produces. It names three kinds of value:

- Creative Expression
- Human Connection
- Distinctiveness

The course examines each dimension, looks at how the three interact, and considers how authenticity relates to the value of creative work.

The Production Lens concerns what the work costs to make, and it has two parts. Production Constraints are the baseline costs of making creative work, and they divide into Time, Effort, and Resources. Technological Complexity describes how technology acts on those constraints.

Setting the two lenses side by side leads to a structural observation. One might expect that cheaper production makes questions of value less pressing, but the course argues the opposite: as production constraints fall, the dimensions of the Creative Value Lens matter more, not less. Once baseline output is cheap, a piece is set apart by what it is for and by what makes it specific.

Consider a designer who finds that a technology has cut the Time and Effort needed for a poster. The Production Lens records that drop in cost. By the course's reasoning, the designer then has more cause to examine the poster's Creative Expression, Human Connection, and Distinctiveness, because low-cost output alone no longer differentiates it.